**The context string built by `retrieve_advanced`**

`retrieve_advanced`, a Python function in the Claude Cookbook's "Retrieval augmented generation" guide (July 2, 2024), builds its context string from different fields than the ones used for ranking. Claude reranks the candidates by reading their summaries. The context, however, contains each selected chunk's `chunk_heading` and `text`, wrapped in `<document>` tags. A chunk is one piece of the indexed knowledge base.

```python
new_context = ""
for result in reranked_results:
    chunk = result["metadata"]
    new_context += (
        f"\n <document> \n {chunk['chunk_heading']}\n\n{chunk['text']} \n </document> \n"
    )
```